Expanding from one Google Cloud project to two on Claude Models on Google Cloud (Anthropic managed), for instance to keep some resources away from certain people or services, brings a setup task with it. You go through the account setup again in the new project, starting from step 2 (enabling the services). The reason is that every project is paired with an Anthropic organization of its own.